**Making Desktop and terminal sessions treat credentials alike**

To keep Claude Code's sandboxed shell commands away from a path such as `~/.aws` or `~/.claude/.credentials.json` in Claude Desktop as well as in the terminal, give that path a `deny` entry in `sandbox.credentials.files`. For the opposite need, reading a location that your session hides by default, list its exact path under `sandbox.filesystem.allowRead`; ask your administrator to do so when the organization limits `allowRead` to managed settings. Your own edits go on the machine running the session, in `~/.claude/settings.json`.